# Code Review: An Image to CAD Workflow Missing Its Loop

**Submitted for review:** a pseudocode outline of an app that uses Claude to turn an image of a metal part into a STEP file, an industry standard format for 3D models.

```text
description = ask Claude to describe the image in detail
model       = ask Claude to model the object with CadQuery, from description
rendering   = create a rendering of model
grade       = ask Claude to grade rendering against the original image
return model
```

**Comment 1: the order is right.** The outline follows the four steps of the Image to CAD workflow: detailed description, modeling with the CadQuery library, rendering, and grading.

**Comment 2: the grade is never used.** The fourth step includes fixing any issues and repeating. Here the model is returned whatever the grade says.

**Comment 3: this should be an evaluator-optimizer.** In that workflow pattern, a Producer takes input and creates output, and a Grader evaluates the output against criteria. In this app, the Producer is Claude modeling and rendering the part with CadQuery, and the grading is Claude checking the rendering against the original image. Both roles are present, but nothing connects them. Rejected output must send feedback to the Producer for improvement, and the cycle ends when the Grader accepts.

**Suggested revision:**

```text
description = ask Claude to describe the image in detail
feedback    = none
repeat:
    model     = ask Claude to model with CadQuery, from description and feedback
    rendering = create a rendering of model
    grade     = ask Claude to grade rendering against the original image
    if grade is accepted: return model
    feedback  = issues found in grade
```